`output_behavior` decides where a Claude API dream, the asynchronous job that reorganizes a memory store, puts its result. By default the dream writes to a new memory store and does not change the input memory store. With `output_behavior` set to `update_existing`, the result is written into the input memory store instead. The Dreams API that provides this setting is in research preview.